Trust runs in two directions for a self-hosted Claude Managed Agents worker (beta) that webhooks trigger. Inbound, the handler checks that a delivered payload carries a valid signature. Outbound, the worker proves its identity when it claims and runs work items. Each direction has its own key. The outbound credential is the environment key, which Python code reads from `ANTHROPIC_ENVIRONMENT_KEY` and supplies as shown below. The inbound check relies on the webhook signing key, exported on the handler host as `ANTHROPIC_WEBHOOK_SIGNING_KEY`.

```python
environment_key = os.environ["ANTHROPIC_ENVIRONMENT_KEY"]
client = anthropic.AsyncAnthropic(auth_token=environment_key)
```